**How to narrow an agent's access with NVIDIA OpenShell and Claude Managed Agents**

Anthropic says that customers who pair Claude Managed Agents, its APIs for building and deploying agents, with NVIDIA OpenShell can limit an agent's actions, review them and confirm that the limits are in place. The steps below cover setup and then the workflow Anthropic suggested on September 28, 2026.

**1. Choose where the sandbox runs.** The sandbox is the isolated environment where the agent's work happens. Managed Agents lets a company bring its own sandbox setup and decide where and how it runs. A sandbox under your control can be on your own infrastructure or with a managed provider.

**2. Get OpenShell.** This secure runtime software from NVIDIA is open source under the Apache 2.0 license. It is available on GitHub and on NVIDIA's developer resources page. It governs and monitors all agent behavior and enforces policies for every action.

**3. Start with narrow permissions.** OpenShell blocks everything unless a rule allows it. Your rules apply to the files, network connections and data the agent accesses, and OpenShell checks every tool the agent tries to use. The rules are enforced outside the agent.

**4. Review the log.** OpenShell records each decision, both those it allows and those it blocks.

**5. Tighten the rules.** Anthropic suggests using Claude to move the rules toward the least access the task needs.

**6. Confirm the result.** OpenShell's policy prover uses mathematical proof to confirm what the agent can reach under the rules your team wrote.